**Rule events serve domain entries and credentials alike**

`ccr_agent_proxy_rule_created` appears in the Activity Feed when a Claude Tag domain entry or Bundle credential is added. `ccr_agent_proxy_rule_updated` appears when a domain entry changes or a credential's hosts or paths change. `ccr_agent_proxy_rule_deleted` appears when either kind is deleted. A credential that is added, deleted or given different hosts records a credential event alongside the rule event. The Claude Tag API is a beta for Claude Enterprise organizations only.